Bedrock-runtime, written in full as Amazon Bedrock (bedrock-runtime), supports the browser use tool through the Messages API with models from five families. The tool lets Claude read and interact with webpages in a browser that your application runs. The listed models are Claude Haiku 5.5; Claude Sonnet 5, 5.5, and 5.6; Claude Opus 4.8, 5, 5.5, and 5.6; Claude Fable 5, 5.1, and 5.2; and Claude Mythos 5.1 and 5.2.